# How to set up visibility before a Claude Enterprise rollout

Visibility has three pieces: conversation content (the Compliance API), operational telemetry (OpenTelemetry export) and retention (how long content is kept). Do this work before members get access, since the time between first access and turning recording on has no content record. These steps follow the default path, which suits a company that has a data-governance policy and a security or compliance review run by a named reviewer.

1. **Map each piece.** For each of the three, write down the company process it plugs into and the person who owns that process. Flag any piece with no existing process before rollout, because a review process built from scratch takes the longest to stand up.
2. **Set retention.** Open Organization settings and use the window that the existing policy gives for this class of content.
3. **Enable the Compliance API.** It also lives in Organization settings, and the Primary Owner turns it on. For Claude chat it is generally available on Enterprise plans, excluding Public Sector organizations.
4. **Route it to the existing review.** Many companies already send security logs to a SIEM or a central collection point with an owner who reviews them, and the Compliance API can go there.
5. **Include audit logs.** These record admin and member actions, as metadata only, with no prompts or completions. Pull them through the Compliance API alongside the conversation record.
6. **Route telemetry, if you want it.** OpenTelemetry export is optional and goes to your observability stack. Claude Cowork's export includes prompt content by default, so filter it in your collector if your policy requires. Claude Code's telemetry is operational data by default, with an opt-in for logging prompts.